The 3-statement-model skill's formula reference in anthropics/financial-services lays out liabilities and equity with a link for most lines. Current liabilities are Accounts Payable from the working capital (WC) schedule and the Current Portion of Debt from the debt schedule, which also supplies Long-Term Debt. Equity is Common Stock plus Retained Earnings from the retained earnings (RE) schedule, and a final check confirms that the sheet balances.

```
LIABILITIES
  Accounts Payable (from WC)
  Current Portion of Debt (from Debt)
  Total Current Liabilities
  
  Long-Term Debt (from Debt)
  Total Liabilities

EQUITY
  Common Stock
  Retained Earnings (from RE schedule)
  Total Equity

CHECK: Assets - Liabilities - Equity = 0
```